Dates and times on an organization invite are written as timestamp strings in the Claude API's example response for Get Invite (`GET /v1/organizations/invites/{invite_id}`). The string `"2024-10-30T23:58:27.427722Z"`, for instance, is the example value of `invited_at`. Two more fields hold strings of this kind: `"2024-11-20T23:58:27.427722Z"` sits in `expires_at`, and `"2019-12-27T18:11:19.117Z"` sits in `accepted_at`.